**Q: How can I tell from a Messages API response that prompt caching is really working across my conversation?**

Look at the response's `usage` field. A turn read from the cache if `cache_read_input_tokens` is greater than 0. Compare it with `cache_creation_input_tokens`, the tokens written to the cache. When caching works, the read count grows every turn while the written count stays small.

Example numbers for three turns of a conversation that opens with a long paper:

| Turn | Read | Written | Not cached (`input_tokens`) |
|---|---|---|---|
| 1 | 0 | 14,050 | 4 |
| 2 | 14,050 | 680 | 4 |
| 3 | 14,730 | 300 | 4 |

In this example, turn 1 writes the paper to the cache, and the later turns read it back.